**Writing up our architecture notes. Can I list skills in Claude Managed Agents as "Claude API only, stable"?**

Both halves of that label need correcting. Skills in Claude Managed Agents, the reusable filesystem-based resources that give an agent domain expertise, have beta status, and the beta header is `managed-agents-2026-04-01`. They also reach beyond the Claude API. Four platforms offer them, each in beta:

- Claude API
- Amazon Bedrock
- Claude Platform on AWS
- Claude Models on Google Cloud (Anthropic managed)

If your notes cover Amazon Bedrock, add one difference: agents there get their skills from folders, without the Skills API or a GitHub repository.